At a design studio, the Macs have a SOCKS proxy as the only proxy in their system settings. Henrik, who looks after the machines, sees that `npm` and `curl` commands run by Claude during tasks go straight out to the internet.

This is how Claude Desktop on 3P behaves on macOS and Windows. The sandboxed shell, the isolated environment where a task's commands execute, skips SOCKS proxies. When the OS proxy settings name only a SOCKS proxy, its commands connect directly to every host. With a PAC (proxy auto-configuration) script, they connect directly to any host for which the script returns only SOCKS proxies.

Henrik has two fixes. He can use a PAC script that returns a `PROXY` or `HTTPS` entry for each host that must go through a proxy, or he can pin a proxy from managed configuration with `egressProxyUrl` or `egressProxyPacUrl`.